No request field on the Claude API is called "orchestration mode". The mode, a session-level switch that makes fan-out to parallel subagents the default for substantive tasks, is assembled by the developer from three documented pieces. The first is an effort level such as `xhigh`. The second is a mode reminder, delivered as a mid-conversation system message on a model and platform that support such messages. The third is standing consent, written into the description of the orchestration tool so that the model runs workflows without asking first while the mode is on.